A museum's visitor assistant declares a custom tool named `get_exhibit_hours`, and the developer has an ordinary function that looks the hours up. She wants the SDK to call it for her but does not know what shape to wrap it in.

The Claude Managed Agents session tool runner in the TypeScript SDK runs allowed custom tool calls and takes tools built with `betaZodTool`:

```typescript
import { betaZodTool } from "@anthropic-ai/sdk/helpers/beta/zod";
import { z } from "zod/v4";

const getHours = betaZodTool({
  name: "get_exhibit_hours",
  description: "Look up opening hours for an exhibit",
  inputSchema: z.object({ exhibit: z.string() }),
  run: async () => "Open 10:00 to 17:00.",
});

const runner = client.beta.sessions.events.toolRunner(session.id, { tools: [getHours], maxIdleMs: 0 });
```

`name` matches the custom tool declared on the agent. `inputSchema` is a Zod object describing the input, and `run` is an async function that returns the result. Note that `z` is imported from `zod/v4`. An older runner can run a denied call, so use the latest SDK.